**Q: `TaskCreated` hook returns `continue: false`, but the task still gets created. Why?**

Claude Code ignores `continue: false` for the `TaskCreated` event. To cancel a task from this hook, use one of the two signals that the event supports: exit with code 2, or exit 0 and print JSON with a top-level `decision` of `"block"`. Either one cancels the task and returns the message to Claude. The JSON form looks like this:

```json
{
  "decision": "block",
  "reason": "A task for this work already exists"
}
```

To let the task stand, omit `decision` from the JSON, or exit 0 without printing any JSON.